**The `pausing` state and the one-minute mark**

`pausing` is a state that a session can show on a self-hosted Claude Managed Agents server, and a session that stays in it after a minute calls for a manual sandbox stop. Compromised code can freeze its worker and go on running with the sandbox's network access, so the pause may never stop it. Suspecting a compromise is reason enough to stop the sandbox yourself. The job takes an administrator's credential and a terminal, prepared the same way as for pausing an agent.